**Found my tool in Claude's Connectors Directory. What kind of connection is that, and will it work on mobile?**

A tool from the Connectors Directory is connected as a remote connector, meaning Claude reaches it through the web instead of through a locally running desktop extension. Yes, it works on mobile. Remote connectors are available on all Claude surfaces, so the tool you add from the directory can be used on web, mobile, Cowork, Claude Desktop and Claude Code. Once it is connected, none of those surfaces needs extra setup before you can use it there.